**Why some rows have no process number**

Devon, a site reliability engineer, matches Claude Code sessions against the processes using memory on his workstation. Some entries from `claude agents --json` have no process number at all, and he suspects a bug.

The gap is expected. In that output, part of agent view (research preview), `pid` and `status` appear only while the session's process is alive. `pid` is the process ID, and `status` is `busy`, `waiting` or `idle`. An entry without them has no live process to match.

Two other fields appear only when set. `sessionId` is the full session UUID, which Devon can pass to `claude --resume`. `name` is the session's name, and for an interactive session he hasn't named, it is one that Claude Code assigns.

```bash
claude agents --json | jq '.[] | select(.pid) | {pid, status, name}'
```